A product designer would like pictures of the interface that an autonomous agent is building. She also wants a quick way to tell which ticket the agent is working on right now.

Both signals exist in riv2025-long-horizon-coding-agent-demo, Anthropic's archived repository whose agent builds full-stack applications from GitHub issues. Its LEARNINGS.md attaches conditions to each one.

S3 screenshots work when the agent generates a frontend, and getting them requires setting the `SCREENSHOT_CDN_DOMAIN` environment variable.

For the current ticket, the demo uses SSM parameters, which are named values stored in AWS. LEARNINGS.md lists two of them:

```
/claude-code/session-id
/claude-code/current-issue
```

These parameters work after the `ssm:PutParameter` permission has been added. The designer can ask whoever deployed the system to confirm that the environment variable is set and that this permission is in place.